Lena has the Admin role in her company's Claude organization. The engineering team asked her to let them call on Claude from their Slack channel, the Claude app is already installed, and she finds that she can't configure it.

The feature is Claude Tag, in beta on the Team and Enterprise plans, and her role is the obstacle. Only a Primary Owner or Owner can set up Claude Tag's access and channels; the Admin role can't. Lena needs to ask someone with one of those two roles. With the Claude app installed, that person provisions Claude's identity, connects the organization's tools and repositories, and picks the channels in which Claude Tag can work. After a channel is ready, the engineers have no individual setup to do.